A construction firm runs Claude Enterprise, and its finance system assigns every job a cost code. Each month, an analyst matches claude.ai projects to those codes in a spreadsheet so that the bill can be split among jobs.

Project tags fit this need: they classify a Claude Enterprise organization's usage and cost. Since December 10, 2026, the Admin API can manage them, in beta. A sync script can list the organization's tag keys, add values to a tag key's list when a new job opens, and set the tags on claude.ai projects from the firm's own systems.

Reporting comes from the Usage and Cost Analytics API, which can break usage and cost down by claude.ai project and by project tag. That breakdown is also in beta, for Claude Enterprise organizations that have access to project tags.